**What "OpenAI SDK compatibility" means on the Claude API**

OpenAI SDK compatibility is a layer, provided by Anthropic, that accepts calls from an official OpenAI SDK and answers them with Claude models through the Claude API. A few code changes are enough to start evaluating a model such as `claude-opus-5-6`. Testing and comparing model capabilities is the layer's primary purpose. For most use cases, Anthropic does not consider it a long-term or production-ready solution.